Sending two `user` messages in a row to Claude does not produce an error: they are merged into one message, and back-to-back `assistant` messages get the same treatment. A conversation can also open with a message whose role is not `user`. Both behaviors come from the relaxed turn ordering introduced in the Claude Messages API on October 8, 2024.